Adding plugins to a Claude Code project can be done in two ways, according to the plugins README in Anthropic's `anthropics/claude-code` repository. A developer can configure them in a file that belongs to the project, or install them from a marketplace using a command inside Claude Code. The project file is `.claude/settings.json`, and the command is `/plugin`.